A sales operations analyst at a software reseller tells her administrator, Ibrahim, that she can't find the Salesforce or Anthropic plugin marketplaces in Claude Desktop. Ibrahim assumed they would appear automatically and suspects a broken install.

The install isn't at fault. In a Claude Desktop 3P deployment managed through the Enterprise Admin Console, where Anthropic hosts the organization's settings, the app doesn't add Anthropic's or Salesforce's plugin marketplaces on its own. An administrator has to choose them.

Ibrahim signs in at claude.ai, switches to the organization, and opens **Organization settings > Desktop 3P > Plugins**. From the **Add** menu, he picks the marketplaces he wants under **Curated by Anthropic** or **From partners**. Like the other settings pages, **Plugins** can be saved only after the **Connection** page has been saved.